Self-hosted sandbox setup in Claude Managed Agents, which puts tool execution on infrastructure you control, has four steps:

1. Create an environment with `config: {type: "self_hosted"}`, which returns an `env_...` ID.
2. Generate an environment key in the Console, on the environment page.
3. Start a worker with the SDK's `EnvironmentWorker.run()` or the CLI command `ant beta:worker poll`.
4. Create sessions with `environment_id=env_...`, exactly as you would for a cloud environment.